Server-side fallback, the Claude API beta that retries a safety classifier refusal on another model, has three typical kinds of problem to troubleshoot: a request that didn't fall back, a response from an unexpected model, and an error on the `fallbacks` field. Errors on the field include a 400 for a list outside 1–3 entries, and a 400 for an entry key other than `model`, `max_tokens`, `thinking`, `output_config` and `speed`. Sending `"default"` under `server-side-fallback-2026-06-01` also returns a 400 error.